A request to `POST /v1/sessions/{id}/events` sends events to the Claude Managed Agents session identified in the path. The endpoint handles each kind of event that an application sends: `user.message` for a user message, `user.interrupt` to interrupt a running agent, `user.tool_confirmation` to approve or deny a paused tool call, `user.custom_tool_result` for a custom tool's result, `user.define_outcome` to begin a rubric-graded iterate loop, and `system.message` to append system-level context.